`probable_standard` is a value of `actuals_confidence` on the `operation_actuals` tab of the claude-for-manufacturing plugin's consolidated dataset. A row with this value stays on the tab and is still shown, but the contract never lets it rank above a geometry-derived estimate. In the contract's example, WO-87412 receives it, with 0.1167 h/pc recorded against a 7.00 min routing standard that also equals 0.1167 h/pc. On the same tab, a null `actual_setup_hours` means the setup and run split is unknown for that work order, and it is never re-amortized as if it were known.